**Answering "who keeps the agent's conversation history?"**

Ask first who operates the service. If Anthropic does, the history of each Claude Managed Agents session sits with Anthropic until you delete it, and legacy zero data retention (Legacy ZDR) doesn't extend to that history. If your own team runs the server, storing the history is your job, though every model call carries the conversation to the inference provider that answers it. That stored history is called the session transcript, and the setup that puts it in your hands is self-hosted Claude Managed Agents.